**Q: My MCP server builds its tool list from a hash map, so the order changes from call to call. The tools are the same every time, so surely the order doesn't matter?**

It does matter. The 2026-07-28 revision of the Model Context Protocol (MCP) specification stated that servers SHOULD return tools from `tools/list` in a deterministic order. Two reasons were given: a stable order enables client-side caching, and it improves prompt cache hit rates for the LLM. The wording is SHOULD, so it is a recommendation and not a MUST-level requirement. Still, making your server emit its tools in the same sequence on each `tools/list` call, for instance by sorting them, brings it in line with the 2026-07-28 guidance.